`state` and `delivery_health` are two fields found in responses from the telemetry destinations API on Claude Platform. That API is in beta, operates at the organization level, and handles create, list, update, delete and test requests for telemetry destinations and their workspaces. The two names are among the response fields and are not the complete set.